`linkedin-ads-creative` is a skill in LinkedIn Ads Optimizer – Automations.app, a plugin in the Claude marketplace. It audits LinkedIn B2B ad creative, formats, copy, landing pages and offer-message match. The material it works from is approved screenshots or existing assets, as the plugin's listing specifies.